`token_url`, `service_account_impersonation_url` and `universe_domain` are fields to check in a Google Cloud credentials file supplied to Claude Desktop on 3P through `inferenceVertexCredentialsFile` for Google Cloud's Agent Platform (formerly Vertex AI). The app may refuse the file if either of the two URL fields points outside Google's own services. It may also refuse a file whose `universe_domain` is anything other than `googleapis.com`.